An assistant for home-network installers works through a router setup, and halfway in, the installer must type a configuration snippet character for character. The developer planned to pull the snippet from the status line. That line comes from progress updates, the short notes that Claude writes between tool calls (shown through the beta setting `thinking.display: "updates"` on the Messages API). The text of a progress update is a summary, so it's the wrong carrier for exact wording. When people need exact text partway through a task, such as code, give Claude a custom tool that sends a message. The app shows the tool's input to the installer. A definition for the `tools` list in Python:

```python
{
    "name": "message_installer",
    "description": "Show exact text to the installer.",
    "input_schema": {
        "type": "object",
        "properties": {"text": {"type": "string"}},
        "required": ["text"],
    },
}
```